How much of a Claude profile a person can change depends on their plan. A paid plan is needed to add or update the name, bio, links, or collections, and people whose sole paid plan is Team or Enterprise may be limited to the bio and photo. Updates start from the open profile: click "Edit" or the pencil icon, or the three dots followed by "Edit profile" where needed, and finish with "Save." The profile feature is in beta on Ultra plans.